**New to all this. Our tickets live in Jira, and a sister team uses ClickUp. Which issue trackers does the Engineering plugin in Anthropic's knowledge-work-plugins repo come with?**

The plugin calls this category Project tracker, and it includes three MCP servers (the connectors that link it to outside tools): Linear, Asana and Atlassian. The Atlassian entry is listed as "Atlassian (Jira/Confluence)", so your Jira tickets fall under an included server. ClickUp is not included, but the Engineering plugin's CONNECTORS.md names it as another option, along with Shortcut. Whichever of these a team connects becomes the meaning of `~~project tracker`, the placeholder that the plugin's files use in place of a specific ticketing product.